Send the same multi-turn history, earlier thinking blocks included, to two Haiku models on the Claude API and the results differ under default settings. One model has the old thinking removed automatically, and the other retains it as input. Removal is the behavior of Claude Haiku 4.5 and every Haiku model before it. Retention is the behavior of Claude Haiku 5.5.